Bedtime stories in a children's reading app are streamed from Claude and saved when the loop ends. A few saved stories have no ending, and on other nights an uncaught exception slips past the PHP handler.

Both symptoms fit a connection that drops in mid-stream. In the Claude API PHP SDK, that failure raises the HTTP client's own exception or none at all, and the SDK's broad `APIException` class doesn't catch it.

The app needs two checks. With Guzzle 7 as the HTTP client, a connection reset raises PHP's `\RuntimeException`, so catch that around the streaming loop. If the server closes the connection in mid-stream, the stream ends with no error, so record whether a `message_stop` event arrived. A story whose stream ended without `message_stop` should be treated as incomplete rather than saved as finished.